**The `user.tool_confirmation` event**

`user.tool_confirmation` is what a client sends to answer a paused tool call in Claude Managed Agents. Its `tool_use_id` is the paused event's `id`, and `result` is `"allow"` or `"deny"`. The decision logic belongs to the developer, who may ask a person or apply a rule; for unattended runs the answer should be `"deny"`. In the Python SDK's `beta` namespace:

```python
client.beta.sessions.events.send(
    session_id=session.id,
    events=[{
        "type": "user.tool_confirmation",
        "tool_use_id": event.id,
        "result": "allow" if approve(event) else "deny",  # you write approve()
    }],
)
```